Doubling a thinking allowance from 20,000 to 40,000 tokens lets Claude Opus 4.5 reason more, though with diminishing returns and added latency. It also crosses a threshold. Anything over 32,000 tokens is a long request that should go through batch processing on Claude Platform, which is the way to steer clear of timeouts. The allowance in question is the `budget_tokens` value of extended thinking, a deprecated feature.